**Will policy-starter tell me which way to go on the tough questions, so I can circulate the result to staff?**

It won't do either. The policy-starter skill in Anthropic's ai-governance-legal plugin states that it does not finalize, distribute or publish the policy, or even recommend a specific position on the hard calls. It produces a draft and surfaces the choices.

That draft AI usage policy is meant to go to a decision-maker. The skill names the GC, managing partner, executive committee, board, head of IT or head of HR as the people to bring it to, and it describes the output as "not a finished policy to circulate."